**From product ticket to tool schema: a `search_database` tool for the Claude API**

A product manager at a furniture shop files this ticket: "The assistant should look up products when shoppers ask about price or stock. It always needs search words. Shoppers may narrow results to one of our three departments, and otherwise we search them all." Each sentence becomes part of a Claude API tool definition, the JSON that tells Claude what a tool is and which inputs it takes.

```json
{
  "name": "search_database",
  "description": "Search the product catalog. Call this when the user asks about current prices or stock.",
  "input_schema": {
    "type": "object",
    "properties": {
      "query": {
        "type": "string",
        "description": "Search words, e.g., oak dining table"
      },
      "department": {
        "type": "string",
        "enum": ["indoor", "outdoor", "office"],
        "description": "Department to search; all departments if omitted"
      }
    },
    "required": ["query"]
  }
}
```

**"Look up products."** This supplies the name. `search_database` states the action plainly, in the style of `get_weather` or `send_email`.

**"When shoppers ask about price or stock."** This is a trigger condition, and it goes into `description`. Claude reads the description to decide whether to use the tool. Recent Opus models reach for tools more conservatively, and on those models a stated trigger measurably raises the rate at which the tool is called when it should be.

**"Always needs search words."** Only `query` enters `required`.

**"One of our three departments."** A closed set of values calls for `enum`, just as a temperature unit is declared with `"enum": ["celsius", "fahrenheit"]`.

**"Otherwise we search them all."** Leaving `department` out of `required` makes it optional, and searching everything is its default.

Both properties also carry a `description` of their own, and the one on `query` includes a sample value.